**Self-hosted sandboxes: control over compute**

Self-hosted sandboxes for Claude Managed Agents, which run an agent's tools on the customer's infrastructure or with a managed provider, put compute decisions on the customer's side. The customer sets both resource sizing and the runtime image. Anthropic's May 19, 2026 announcement says this gives agents doing compute-heavy work, such as long builds or image generation, the CPU, memory and capacity the task needs.